When Anthropic won't take your bucket for transcripts, there is a way to try for a partial result. Repeat the Enterprise Frontier Safeguards (beta) attach request on the Claude Platform Admin API with only one change, the removal of the refused field, `transcripts_storage`. This is open to you for every error that refuses the bucket in that field. You may end up with just `safeguards_storage` attached, or the retry may be refused with `transcripts_storage_required`.